**New to Managed Agents: what is this `injection_location` thing next to `networking`?**

*A teammate's credential definition has it and mine doesn't.*

It is an optional setting on `environment_variable` credentials in Claude Managed Agents vaults (beta). These credentials put an opaque placeholder in the agent's sandbox and swap in the real secret as a request leaves. The `injection_location` object says which parts of that outbound request qualify for the swap. It has two booleans: `header` for request headers and `body` for the request body. Place it inside `auth` at the same level as `networking`:

```json
{
  "type": "environment_variable",
  "secret_name": "NOTION_API_KEY",
  "secret_value": "ntn_your-secret-here",
  "networking": {"type": "limited", "allowed_hosts": ["api.notion.com"]},
  "injection_location": {"header": true}
}
```

Java and PHP spell the field `injectionLocation`, and C# and Go use `InjectionLocation`. Environment variable credentials don't yet work with self-hosted sandboxes.